Finding where a bug really comes from takes three moves for the coding agent in the AWS re:Invent 2025 demo. It triggers the issue reliably and records the reproduction in the file claude-progress.txt. It then narrows the domain by asking whether the fault is frontend, backend or integration, which component or file is involved, and what the last working state was, using `git log --oneline`. Last, it follows the data with console.log calls at input, processing and output. These moves make up Step 2, "Root Cause Analysis", in `prompts/DEBUGGING_GUIDE.md` of the archived anthropics/riv2025-long-horizon-coding-agent-demo repository.